The diligence-issue-extraction skill, in Anthropic's corporate-legal plugin (claude-for-legal repository), sets four checks for corporate documents: cap table accuracy with outstanding options or warrants, board consent requirements for the transaction, stockholder agreement restrictions (drags, tags, ROFR), and subsidiary structure with intercompany arrangements. Its IP set also has four: the ownership chain, meaning whether founder and employee assignments are in place; open source in the product, for copyleft risk; key IP licensed versus owned; and pending or threatened IP litigation.